Rafael handles deployments for a booking site. Some settings only take effect when the app is built, and a connection string needs an odd ending to work. He is unsure whether such small oddities belong in the notes kept for Claude.

They do, according to the update guidelines of the claude-md-improver skill in Anthropic's CLAUDE.md Management plugin. The guidelines recommend adding configuration quirks to CLAUDE.md because they are environment-specific knowledge. They give two examples: variables that must be set at build time rather than runtime, and a Redis connection that needs a suffix for IPv6.

```markdown
## Config

- `NEXT_PUBLIC_*` vars must be set at build time, not runtime
- Redis connection requires `?family=0` suffix for IPv6
```

Rafael lists the quirks of his own environment under a Config heading, one bullet for each setting.